Kenji runs Claude Code in a GitHub Actions job with `CLAUDE_CODE_SUBPROCESS_ENV_SCRUB=1`, the setting that strips credentials from subprocess environments. He assumed the repository token was hidden too, until he saw a Bash command call the GitHub API successfully.

The scrub deliberately spares four variables: `GITHUB_TOKEN`, `GH_TOKEN`, `GH_ENTERPRISE_TOKEN` and `GITHUB_ENTERPRISE_TOKEN`. Keeping them lets `gh` and scripts that talk to the GitHub API go on working.

Kenji has two steps available. First, because the token remains readable, he should give the job the narrowest `permissions` it needs. Second, if he wants a GitHub token gone from the environment that sandboxed Bash commands start with, he adds a `deny` entry under `sandbox.credentials`. That entry applies to commands running in Claude Code's sandbox.